**Third-party plugin might set an API key in our tenant process. Can requests defend themselves?**

*Single-tenant deployment, customer's Linked billing token. I don't control everything that touches the environment.*

Yes, there is a per-request guard for a process where `ANTHROPIC_API_KEY` could replace the customer's OAuth access token. Every request from that process should carry all three of these together:

1. The `anthropic-user-profile-id` header, naming the user profile tied to that customer.
2. `billing_policy` with `bill_to: "user_profile"`.
3. The beta header `user-profiles-billing-2026-10-01`.

With the guard in place, a request that goes out with the key either fails or bills the customer that the header names. The header without `bill_to: "user_profile"` leaves the bill with you. Unsetting the key remains the first step where you can manage it. Claude Platform OAuth and Linked billing are in beta.